**Q: Zapier and Claude: what were the headline numbers?**

Anthropic's Claude Enterprise case study on Zapier, titled "Zapier builds an AI-first remote culture with Claude Enterprise," reported three key results:

- AI adoption reached 89% across all employees, which was the highest level in Zapier's history.
- Zapier had deployed more than 800 AI agents internally, a number that exceeded its employee count.
- Usage of the Anthropic app grew 10x year over year.

The first two figures describe what happened inside Zapier, a fully remote automation company. The second one means that Zapier had more internal AI agents than people on staff at the time of the case study.